# How to connect Datadog to Claude Tag

This procedure starts in Datadog and finishes in the Claude Tag admin settings.

**1. Make two keys in Datadog.** Under a service account, create an API key. Under that same service account, create an Application key too. Read scopes travel with the Application key, so restrict it to read-only roles. Datadog explains key creation at https://docs.datadoghq.com/account_management/api-app-keys/.

**2. Decide on reach first.** The first credential added for a service from the **Claude's connectors** tab goes on in every workspace and channel the moment it is saved. If Datadog should be available in fewer places, sort that out before saving.

**3. Open the form.** Go to **Organization settings > Claude Tag > Claude's connectors**, click **Add**, and pick the Datadog entry for the site your Datadog account is on.

**4. Fill in the fields.** They are identical for every Datadog entry:

- **Claude's API key** takes the Datadog API key.
- **Claude's application key** takes the Datadog Application key. The form treats it as optional, but reading metrics, monitors, and dashboards depends on it.
- **Allowed websites** arrives preset to the API host of the entry you picked.

**5. Keep the plugin.** The Datadog plugin from Anthropic's plugin marketplace tells Claude how to call the API. Leave its box selected if the form shows one, and otherwise add it from the **Skills and plugins** tab.

**6. Save.** Click **Connect**.

**7. Check the result.** Start a new thread in a channel where the connector is on and send:

```text
@Claude what can you access from this channel?
```

Once the connector is live, Datadog is among the items Claude lists.